**How do I see the history of changes in a Managed Agents memory store on Bedrock?**

Call the beta List Memory Versions endpoint on Amazon Bedrock: `GET /anthropic/v1/memory_stores/{memory_store_id}/memory_versions`. Its one path parameter, `memory_store_id`, is the `memstore_...` ID of the memory store whose version history you want. Each entry that comes back is a memory version, a record of one change to a memory. This curl request lists the versions of one store:

```bash
curl https://bedrock.$AWS_REGION.amazonaws.com/anthropic/v1/memory_stores/$MEMORY_STORE_ID/memory_versions \
    -H 'anthropic-version: 2026-10-21' \
    -H 'anthropic-beta: managed-agents-2026-04-01' \
    --aws-sigv4 "aws:amz:$AWS_REGION:bedrock" \
    --user "$AWS_ACCESS_KEY_ID:$AWS_SECRET_ACCESS_KEY" \
    -H "x-amz-security-token: $AWS_SESSION_TOKEN"
```

The path takes the store's ID, not a memory's `mem_...` ID.